Many plugins can get a new organization-wide installation value from one write in Claude Enterprise. Setting a different default installation setting on a plugin marketplace affects each plugin that inherits the default, yet the Compliance API Activity Feed logs nothing for those plugins individually. It logs one marketplace-level event, the same one used when an administrator or owner starts a synchronization in claude.ai. That event is `marketplace_updated`.